**`disabled` and `between_tools` support flags**

Under `capabilities.thinking.types` in the Claude API's beta Models API, `disabled` and `between_tools` are the two types that turn thinking off. Each is false exactly when a request sending that type gets a 400 from the model. `disabled` is true on a model that does not support thinking. A true value is no guarantee of success, since the request can still be rejected for another reason, such as an effort level the model does not allow with thinking off.